Whichever Claude model your product calls through the Messages API on the Claude API, the status of charging that usage to a customer's own Claude organization is the same: it's supported, and it's in beta. All models are covered at Beta status. The feature that provides this is Linked billing, part of Claude Platform OAuth, and its endpoints, parameters, and behavior can change during the beta.